**Q: I saw something called "Shadcn UI" in the Claude marketplace. Is that the component library itself, or something else?**

It is something else, though closely related. Shadcn UI is a plugin listed in the Claude marketplace on claude.com, and what it contains is a server for shadcn/ui components. Specifically, it is an MCP server, where MCP stands for Model Context Protocol. The listing describes it as "A Model Context Protocol (MCP) server for shadcn/ui components," and it serves material about those components to AI assistants. The plugin's marketplace page is at claude.com/marketplace/plugins/shadcn-ui, and it includes an "Add to Claude" link.